An amateur-astronomy planner starts observing sessions on Claude Sonnet 5.5 or Claude Haiku 5.5 and promotes complicated nights to Claude Opus 5.5. On promotion it would like to update the location in the user's opening message. The developer wants evidence about what that does to reasoning from the smaller model.

An observation of preserved thinking dated 2026-10-14 covered this case. A `thinking` block from Claude Sonnet 5.5 or Claude Haiku 5.5, replayed to Claude Opus 5.5, gave `[]` (no findings) on an unchanged history. After an edit to the first user message, the block was dropped as `prefix_binding_mismatch`.

Claude Opus 5.5 reads those models' blocks and therefore applies the prefix check, the test for changes to earlier content, to them as well. The planner should leave the opening message alone and append the new location as a later message.